**`manifest_error_code` and `error_code` in marketplace validation reports**

`manifest_error_code` and `error_code` are the stable codes attached to findings in the report that the Plugins API returns when a Claude Enterprise organization validates plugin marketplace content. `manifest_error_code` is set when nothing could be validated. `error_code` appears on every `plugin_errors` entry and on every warning. For a plugin with several problems, `error_code` holds the code of the first one, while `error` joins the messages of all of them. A `plugin_errors` entry looks like this:

```json
{
  "name": "deploy-helper",
  "error": "The plugin has a top-level bin/ directory.",
  "error_code": "marketplace_sync_bin_directory_not_allowed"
}
```